**Q: We have a parent organization with several linked ones. Can a single key pull connector requests for each child, or do I need a key per org?**

A single key works if it is the right kind. On List Connector Requests (`GET /v1/organizations/connector_requests`), a `read:compliance_org_data` or `read:org_audit` key created for all of a parent organization's linked organizations can pass `organization_id` to read a child organization instead of the one the key was created in. Give the child's UUID or its `org_`-prefixed ID.

Any other key may pass only its own organization's ID. A key with no organization of its own must always pass `organization_id`. The `read:compliance_org_data` scope is accepted only while the Compliance API is enabled, and the Connectors API is in beta for Claude Enterprise organizations only.